Where the subject of a search is an individual, one Claude marketplace plugin lists three matching tools under the `asic_mcp__` prefix. An individual lookup is named in `asic_mcp__order_individual_lookup`, an individual extract in `asic_mcp__order_individual_extract`, and an individual extract order in `asic_mcp__fetch_individual_extract_order`. The plugin whose tool list contains this trio is InfoTrack, which covers legal, property and compliance searches in Australia.